**Q: We're stuck on MCP `2025-11-25` for now. What does advertising an extension look like there?**

On Model Context Protocol version `2025-11-25` and earlier, it happens in the `initialize` handshake. The client lists extensions in `params.capabilities.extensions` of the request:

```json
"capabilities": {
  "elicitation": {},
  "extensions": {
    "io.modelcontextprotocol/ui": {
      "mimeTypes": ["text/html;profile=mcp-app"]
    }
  }
}
```

The server answers in `result.capabilities.extensions` of the response:

```json
"capabilities": {
  "tools": {},
  "extensions": {
    "io.modelcontextprotocol/ui": {}
  }
}
```

Extension identifiers and settings objects follow the same rules as in `2026-07-28` and later: each extension defines its settings schema, and `{}` means no settings. Because the field isn't in the published schemas for these versions, check that your SDK can send and receive it and that the extension supports the negotiated version.